At a property management company, Diego maintains an internal assistant built on Claude. He needs a list of buildings to appear on screen in his app. His first attempt was to ask Claude for the list in chat and then parse the reply, which feels backwards because the data is meant for his interface.

When the goal is getting data into an app or its UI, the MCP (Model Context Protocol) primitive to use is resources. Resources are controlled by application code, while tools are controlled by Claude and prompts by users. Diego should offer the building list as a resource on his MCP server. His application then decides when to fetch it and how to display it.